A sales rep with no legal training got a passing triage on a customer's confidentiality agreement and wants to countersign it before the afternoon demo. The nda-review skill in Anthropic's commercial-legal plugin (claude-for-legal repository) places a gate between GREEN, its route-to-signature result, and the signature itself. Claude first reads `## Who's using this` in `~/.claude/plugins/config/claude-for-legal/commercial-legal/CLAUDE.md`.

If the Role there is Non-lawyer, Claude tells him: "This step has legal consequences (countersigning an NDA binds the company). Have you reviewed this with an attorney?" A yes lets the process continue, and a no gets him a brief to bring to an attorney. The skill instructs Claude not to proceed past this gate without an explicit yes, so silence or a vague reply from the rep does not count.